A file larger than 8 kB, content containing a private key, and text that is not a `BEGIN CERTIFICATE` block all fail when you try to register a CA certificate for an MCP tunnel on Claude Platform (research preview). A valid certificate can be pasted as PEM, dragged onto the text area as a file, or selected as a `.cer`, `.crt`, or `.pem` file through **Choose file**. All of this happens in the modal window opened by **Add certificate** on the tunnel's detail page in the Claude Console.